A rolling mean of sales is enough for a forecast only in a narrow case, according to the StockPilot workshop from Code with Claude 2026. The horizon must be no longer than 14 days, `is_seasonal` and `promo_next_month` must both be 0 for the product, and the task must say nothing about a promo, a holiday or a change in trend. These requirements apply together, not as alternatives. The workshop's `forecasting` skill calls this case Path A, in which the agent gets the number through code execution.